A public library wants its "what should I read next?" page to show Claude's suggestions as they are written. The developer's first draft calls the Claude API straight from the browser, which puts the API key in the page's JavaScript.

The Claude TypeScript SDK can relay a stream instead. The server makes the call and passes the stream on:

```typescript
const stream = client.messages.stream({
  model: "claude-opus-5-6",
  max_tokens: 64000,
  messages: [{ role: "user", content: "Suggest three sea adventures" }],
});
return new Response(stream.toReadableStream());
```

The browser rebuilds it from the response body `res.body` and needs no API key:

```typescript
import { MessageStream } from "@anthropic-ai/sdk/lib/MessageStream";

const stream = MessageStream.fromReadableStream(res.body!);
```

Every event travels along this path, thinking and tool calls included. If the library later adds a catalog-search tool and patrons shouldn't see those calls, the server should send only the text.